How skills (reusable, file-based expertise) arrive at a Claude Managed Agents (beta) agent depends on the platform. An agent running on Amazon Bedrock gets them from folders, so plan without the Skills API and without GitHub there. In the general case there are two options: list the skills in the agent's `skills` array, or keep them in your code base and load them from a trusted GitHub repository mounted on the session.